**Will stored files survive a model switch?**

A plant-identification app resends the same reference photos and care guides in every request. The developer wants to store them once, and he may move from `claude-sonnet-5` to `claude-haiku-5-5` later.

The Files API fits, and it is available on every model. Each upload returns a `file_id`, which a Messages API request places in a `document`, `image` or `container_upload` block instead of the content itself. The block type must match the file, so the photos go in `image` blocks.

One condition applies: a `file_id` reference works on models that support that file type. Images are supported on all current Claude models, while model support for PDFs and for code execution tool file types needs checking separately. Uploaded files are accessible to the whole workspace, so the app should never accept file IDs from untrusted sources.